Malformed YAML at the top of a Claude Code skill file once caused a silent failure. From release 2.1.186, the body of the skill loads anyway and its metadata is left empty. That release also allowed camelCase, snake_case or kebab-case spelling for the keys `display-name`, `default-enabled`, `fallback` and `metadata.*`. Both changes concern the frontmatter of `SKILL.md`.